**`run_workflow` keeps refuted results**

`run_workflow`, the handler for the custom Workflow fan-out tool in Anthropic's Python orchestration mode example for the Claude API, applies no filter based on verdicts. Each subagent result appears under `[agent N: task]`, its verifier's ruling follows under `[verify N]`, and all pairs are joined into a single string. The orchestrating model (`claude-opus-5-6` in the example) receives both halves so it can weigh a finding alongside its verdict.

```python
joined = "\n\n".join(
    f"""[agent {index + 1}: {task}]
{result}

[verify {index + 1}]
{verdict}"""
    for index, (task, result, verdict) in enumerate(zip(subtasks, results, verdicts))
)
```